# Translating requests into Claude Managed Agents settings

Product requests rarely name a parameter. Each one below is matched to its feature in Claude Managed Agents (beta), along with the place where it is set.

**"The assistant goes quiet whenever a render job is running."**
Slow tool calls are what async tools address. Pass `async_tools` when creating the session, and the agent can carry on working and reply to messages while those calls run. The client's duty is to answer each call as its event arrives.

**"It has to call our weather vendor, which offers a plain API and a secret key."**
Since the vendor is not an MCP server, store the key in Vaults, the credential store, as an `environment_variable` credential. The secret is swapped in at egress. This approach does not suit every setup. In a self-hosted sandbox, where tools execute on your own infrastructure, use a custom tool so that the secret stays on the host side.

**"Can we choose where the model runs?"**
The location of model inference is pinned with `model.inference_geo`, the setting for data residency. It lives on the agent, a single session can override it, and roster uniformity applies.

**"The tone is off. Should we make a new agent?"**
Update the existing one with `POST /v1/agents/{id}`, or edit its file and re-run `ant apply` if the agent is managed that way. The agent is created first, once, before any session. An update that changes it bumps the version, and running sessions keep their pinned version. A new session can pin explicitly with `{type: "agent", id, version}`.